**Troubleshooting: the same refusal is counted more than once in Claude Managed Agents**

**Symptom.** A dashboard or alert that counts refused turns in a Claude Managed Agents session shows several refusals where you expected one. The session uses async tools.

**Background.** A refusal occurs when a safety classifier declines a request. In Managed Agents it stops the current turn and leaves the session idle, and your code learns about it from the `session.status_idle` event.

**Likely cause.** With async tools, idle events that arrive later can repeat a refusal that was already reported. A handler that adds one to a counter, or fires an alert, for each idle event showing `refusal` can therefore react several times to a single decline. Seeing a refusal on an idle event doesn't prove that a new one took place.

**What to do.**

1. Confirm that the session uses async tools, because that is the condition under which the repetition can occur.
2. Read the script and thread rules for async tools, which govern how these repeats behave.
3. Change the handler so that it doesn't assume one idle event equals one new refusal.

**What not to do.** Don't try to remove duplicates by narrowing detection to a single field. `stop_reason.type` may be the lone marker of a refusal on one turn and `stop_details.type` on another, so dropping either check swaps an overcount for missed refusals.